The spreadsheet of third-party software at a trade-show organizer has a blank column headed "where it's downloaded from." The engineer connecting the exhibitor database to Claude needs exact addresses for one deployment package and two containers.

Anthropic publishes all three artifacts of an MCP tunnel in Claude Enterprise under `us-docker.pkg.dev/anthropic-public-registry`. The Helm chart is at `charts/tunnel`, and the images are at `images/tunnel-gateway` and `images/tunnel-client`. Each one is referenced by digest, after an `@`:

```text
us-docker.pkg.dev/anthropic-public-registry/charts/tunnel@<chart-digest>
us-docker.pkg.dev/anthropic-public-registry/images/tunnel-gateway@<gateway-digest>
us-docker.pkg.dev/anthropic-public-registry/images/tunnel-client@<client-digest>
```

He replaces each placeholder with a `sha256:` digest from the MCP tunnel releases page rather than from the registry, because older signed releases also pass the signature check. These references are what he passes to cosign 3 or later for verification, and the two image references serve as base images for any custom build.